Freelancers sign in to a project-status tool with their own GitHub accounts. One shared agent already declares the GitHub MCP server (a tool service reached by URL), and the developer was about to clone that agent per user just to hold each person's token.

Claude Managed Agents supplies those credentials at session creation instead. A vault stores credentials for MCP server URLs, and a session attaches one or more vaults through `vault_ids`. In the Ruby SDK:

```ruby
session = client.beta.sessions.create(
  agent: {type: "agent", id: agent.id, version: agent.version},
  environment_id: environment.id,
  async_tools: {type: "enabled"},
  vault_ids: [vault.id]
)
```

The agent's server declaration carries no authentication, so the same agent serves everyone while each session receives the vault of its user. That vault must hold a credential for the MCP server URL that the agent declares.